If an organization wants each use of a change-making connector tool in Cowork to need approval, rather than one approval covering later uses automatically, the setting to turn off is the "Always allow" option for connector tools. It has no effect on connector tools that are read-only. Turning it off appears in the Claude Compliance API activity feed as `org_cowork_mcp_always_allow_disabled`, and turning it on appears as `org_cowork_mcp_always_allow_enabled`.